**Q: Every Claude model ID ends in a date stamp, right? What's the date I should tack onto Sonnet 4.6 for Claude Code?**

There is no date to add, because the ID for Sonnet 4.6 is simply `claude-sonnet-4-6`. Among the models Claude Code supports, a date suffix appears only on the three 4.5 models:

- Opus 4.5 uses `claude-opus-4-5-20251101`.
- Haiku 4.5 uses `claude-haiku-4-5-20251001`.
- Sonnet 4.5 uses `claude-sonnet-4-5-20250929`.

Models from version 4.6 onward have undated IDs, such as `claude-opus-4-7` for Opus 4.7 and `claude-fable-5-2` for Fable 5.2. A terminal session on Sonnet 4.6 therefore starts with:

```
claude --model claude-sonnet-4-6
```